Before adopting Terraform for a legal-research startup's Claude setup, the lead engineer wants a list of what to gather in advance. She intends to import agents, skills, vault credentials and a deployment, then run `terraform plan -generate-config-out=generated.tf`.

With the Anthropic Terraform provider, three kinds of values are absent from the generated file:

* **Secrets** can't be imported. They belong in write-only arguments, whose names end in `_wo`, on vault credentials and on a deployment's GitHub repository.
* **Skill files** can't be imported either. They belong in each skill's `file` blocks.
* **URLs** are sensitive, so they come out as `null`. They belong in each agent's `mcp_servers`, and in `mcp_server_url` and `token_endpoint` on vault credentials.

She collects these values, adds them in `generated.tf`, checks the result with `terraform plan`, and completes the import with `terraform apply`.